**I'm writing code that consumes the result of `forward_bugs_to_engineering`. What shape comes back when it works, and is the AI analysis in there?**

In the email-agent demo of anthropics/claude-agent-sdk-demos, this TypeScript action handler resolves to an `ActionResult`, the object that reports an action's outcome. On success it has `success: true`, a `message` that names the priority, and a `data` object with three fields:

```typescript
return {
  success: true,
  message: `Bug report forwarded to engineering team with ${priority} priority`,
  data: {
    priority,
    affectedFeature,
    originalSender: email.from_address
  }
};
```

`originalSender` is the address of the customer who sent the report. The AI analysis of the bug is not part of `data`; it goes into the body of the email forwarded to engineering.